**Reading a 403 from plugin marketplace repository validation**

When a check of a GitHub plugin marketplace for claude.ai fails with HTTP 403, the field to inspect in the response body is `error.details.error_code`. On Validate Plugin Marketplace Repository, a Plugins API endpoint for Claude Enterprise organizations, the general HTTP errors can occur, and one endpoint-specific code is listed in addition to them. That code, sent with status 403, is `sandbox_egress_restricted`.